**Comparison: manual processes and AI agents, as Anthropic's financial services guide contrasts them**

Anthropic's financial services guide to building autonomous AI agents opens by telling its reader, "Your team is stuck between two worlds." It then describes institutions under strain and teams that already use AI agents. Both descriptions below are the guide's own claims.

**Institutions that depend on manual work**

According to the guide, manual technologies and processes were once hallmarks of prudent risk management. It argues that they now create operational bottlenecks that limit growth and innovation. Three pressures are mounting on institutions:

- Their infrastructure is aging and needs costly modernization.
- Digital-native competitors are capturing market share.
- Customers expect financial experiences that are real-time and personalized.

**Teams that use AI agents**

Teams using AI agents, the guide says, are already turning these pain points into competitive advantages. It names Verisk and NBIM as examples of financial services leaders and credits leaders like them with three outcomes:

- They help millions of customers at once.
- They catch fraud before it happens.
- They turn loan processes that took weeks into same-day approvals.

These outcomes are attributed to "leaders like Verisk and NBIM" as a group, and the executive summary does not assign each one to a particular organization.

**The route that the guide offers**

For institutions that want to make the change, the guide shows how to build secure, scalable agents using Claude, Anthropic's family of models. Deployment runs through Amazon Bedrock's fully managed generative AI infrastructure. The stated goal is to get beyond experiments to deployments at production scale that satisfy a financial institution's standards for compliance, security and performance.